`PluginShare` is the Claude API object that stands for one share given by the owner of a member-owned Plugin. Two properties define how it can be used. First, shares are read-only in this API, so they can be listed with `GET /v1/organizations/plugins/{plugin_id}/shares` but not changed through it. Second, a share has no ID of its own.